`sandbox.filesystem.allowRead`, when a developer sets it in their own Claude Code settings, lets sandboxed commands read the paths it lists. It wins even if the organization denies those paths through `sandbox.filesystem.denyRead`, through `Read` deny rules, or through the Enterprise Admin Console's **Block reads outside working directories** setting. The override reaches sandboxed commands only. Claude's file tools in Claude Code keep obeying the `Read` deny rules and **Block reads outside working directories**.